**`importThirdPartyHistoryIntoOrgUUID` and computers that migrated on older releases**

`importThirdPartyHistoryIntoOrgUUID` is a Claude Desktop key for the migration from a cloud provider to Claude Enterprise, and leaving it deployed matters for computers that migrated early. A computer that migrated on a release earlier than Claude Desktop 4.16336.0 writes the migration status file after it updates, provided the key is still deployed. A computer that migrated before 3.1623.0 also adds plugin marketplaces once it updates. It does not, however, add folders to the sessions and projects that it already migrated.